# Pull request: separate result builders for live and batch traffic

**Context.** Our invoice agent calls the Claude Messages API live during the day and uses batch processing overnight. Both paths shared one Python function that built `tool_result` blocks. We are adopting async tools on the live path, where a slow call gets a running result first and a late result afterward.

**Changes**

```python
def live_result(call_id, status, text):
    # status is "running", "completed" or "failed"
    return {"type": "tool_result", "tool_use_id": call_id,
            "status": status, "content": text}

def batch_result(call_id, text, error=False):
    block = {"type": "tool_result", "tool_use_id": call_id, "content": text}
    if error:
        block["is_error"] = True
    return block
```

**Reasons**

- Batch processing doesn't allow a `status` field on a `tool_result` block, whatever the value, so `batch_result` never writes one.
- `live_result` never writes `is_error`. The old function added `is_error: false` by default, and even that value can't sit beside `status`. Callers that pass `"failed"` must supply non-empty text, the same rule that `is_error: true` has.
- `reconcile_ledger` used to return "started, check back later" with no `status`. That first result is final regardless of its wording, so no late result could follow. Only `running` makes a call async; `completed` and `failed` don't.

**Policy.** Tool definitions are untouched, since nothing in them marks a tool as async. We choose for each call. Of three common patterns (always for a slow tool, only when unfinished after a few seconds, or Claude's choice through our own input such as `run_in_background`), this change takes the second for `reconcile_ledger`.

**Reviewer note.** Calls that open with `completed` or `failed` don't need the wait tool. It is declared anyway from the first live request, because any request whose `messages` contain a running or late result must include it.